**Q: In the canva-creator example, does Claude just start making designs, or does the owner get to see the schedule and move things around first?**

The owner sees the schedule first. Stage 1 of the worked example for the canva-creator skill, in Anthropic's small-business plugin, has Claude present a posting calendar for approval. The calendar is a table with five columns: Date, Channel, Theme, Asset type and Caption angle. One row, for instance, reads Jun 2, Instagram feed, linen dresses launch, square post, product intro. The boutique owner approves with a change: "move Jun 11 to Jun 12, I'm posting about the sale that day. Otherwise great." Claude updates the calendar with that date change and then proceeds to Stage 2, Canva asset generation.